After renaming an older Anthropic alert subscription, a developer at a vineyard harvest-planning service ticked "moved to our own key" on the migration checklist. The tick was only partly earned.

The subscription is an organization webhook endpoint (beta on the Claude API), and the company's default workspace uses a customer-managed encryption key. Different requests bring different values under that key:

- Creating an endpoint with `POST /v1/organizations/webhooks` encrypts `name`, `description` and the signing secret.
- Any update with `POST /v1/organizations/webhooks/{webhook_endpoint_id}` encrypts `name` and `description`, whichever field it changes.
- Replacing the secret with `POST /v1/organizations/webhooks/{webhook_endpoint_id}/regenerate_signing_secret` encrypts the signing secret.

The rename covered `name` and `description`. Because this endpoint predates the key, its signing secret stays under Anthropic's key until it is replaced. The old secret stops working at once when that happens, so the receiver that verifies deliveries needs the new one right away.